Classic projects are the earlier kind of project in claude.ai chat and Cowork, which group conversations and reference files but have no threads. Members keep them after a Team or Enterprise organization turns on the new Projects, the public beta Claude Code feature where Claude coordinates threads. A member can upgrade a classic project they created, starting from that project's page. Not every one qualifies: a shared or archived project, for example, can't be upgraded.